**Hi all, our reporting service is joining the cluster and shouldn't have the same Claude API access as our chatbot, which already authenticates through Idira SWA. Is adding one more rule enough, or is there more to create?**

You need two new resources: a Workload Identity Federation rule and an Anthropic service account. The service account is the identity a workload acts as on the Claude API, and the rule maps a SPIFFE ID from Idira Secure Workload Access (SWA) to it through `target.service_account_id`.

The guideline is one rule for each Anthropic service account, so don't point a second rule at the chatbot's account. Create a service account for the reporting service, then create a rule that targets it and matches the reporting service's full SPIFFE ID. Give that workload the new IDs in `ANTHROPIC_FEDERATION_RULE_ID` and `ANTHROPIC_SERVICE_ACCOUNT_ID`.